One response in a solar installer's planning assistant holds a call to the app's slow shading analysis plus a server tool call that has no result yet. Meanwhile, an earlier roof survey has finished. The developer needs to know what the next request should contain.

With async tools on the Claude Messages API, look at `stop_reason`. If it is `tool_use`, answer the response's `tool_use` blocks in one `user` message. The shading analysis can get a running result, which reports it as still in progress, as its first result. The roof survey's late result, which follows its own earlier first result, can go in the same message. If the response includes a call to the wait tool, don't hold it. The message can contain only `tool_result` blocks.

If `stop_reason` is neither `tool_use` nor `pause_turn`, for example `max_tokens`, leave the response out of `messages`.